**`system-openssh` as the value of `sshTransport`**

`system-openssh` is the `sshTransport` value that makes Code in Claude Desktop on 3P connect with the device's OpenSSH program. The client's own support for Kerberos, certificates and `ssh_config` then applies. The program must be OpenSSH 7.6 or newer, and on Windows normally Win32-OpenSSH 9.4 or newer. Which program runs is decided by `sshClientPath`, the key holding the absolute path to `ssh`. If that key is unset and Windows has no usable client, the app turns to its built-in SSH library instead.